A fallback phrase is an exact sentence, written into the prompt, that Claude is told to give when it is unsure or when the material lacks what it needs. It puts into practice the technique of letting Claude admit uncertainty, which reduces hallucinations (incorrect or context-inconsistent text). A prompt asking Claude to analyze an acquisition report might close this way:

```text
If you're unsure about any aspect or if the report lacks necessary information, say "I don't have enough information to confidently assess this."
```

The pattern lowers the rate of false statements without eliminating them.